The developer who runs the help desk bot at a solar-panel installer sees a wave of similar tickets. Field technicians can't reach the company's Claude organization on their phones, and an office manager can't reach it from home. One technician adds, puzzled, that his personal Claude account still opens.

These reports match the Claude Enterprise IP allowlist, a beta feature that limits an organization's covered apps to specific IP ranges. Phones on mobile data, home Wi-Fi, and laptops that are off the VPN are blocked until they connect through a listed network. The block concerns that organization only: affected users can still sign in, and they can use other organizations or a personal account. The bot's answer can tell staff to join a network on the list, such as the company VPN if its range has been added.